Voice and Tone is one of the checks that the `brand-review` skill in Anthropic's Marketing plugin runs when brand guidelines are configured. It asks whether the content matches the defined brand voice attributes, whether the tone is appropriate for the content type and audience, and whether any shifts in voice feel inconsistent. The skill instructs Claude to flag the specific sentences or phrases that deviate and to explain why each one does.